Would hiring a few more people clear the backlog? A recruiter at a large enterprise raises the question after the security team asks for more staff, and she wants a rough sense of how much one good hire can get through. Damiano Bolzoni, co-founder and CTO of the cybersecurity startup Kai, gave a figure in the Kai case study on claude.com.

"A skilled security analyst can thoroughly investigate 10 to 20 vulnerabilities per day," Bolzoni said. "Our customers were sitting on millions of findings." The mismatch arises because scanners inside a large enterprise never stop producing findings, and every finding waits on a human security team to investigate it. Kai's response was a platform that uses Claude as its analysis layer to investigate, triage and remediate findings autonomously.